**Questions and answers: how Factory designed its Droids**

*What are Droids?*
They are AI systems from the company Factory that automate software engineering tasks. Anthropic's Factory case study describes how they are built on Claude.

*What problem were they meant to solve?*
Eno Reyes, CTO and Co-Founder of Factory, traced it to growth. As companies expand and software accumulates, he said, organizational structure and engineering practices lose consistency, and bottlenecks and slowdowns follow. He found no single tool or system able to cope with the ambiguity of navigating the entire software lifecycle, particularly one that scaled along with the organization.

*What does Factory want these systems to be capable of?*
Reyes said Factory is trying to model human cognition, which calls for systems that are "agentic in nature." By his account they must plan, break goals into subgoals, reflect on failure and refine tasks while acting. They also need short-term and long-term memory, information retrieval and tool use. He credited Anthropic and Claude with consistently delivering what Factory needed to get there.

*Did one model do all the work?*
No. In the case study, Factory divided tasks between two models. Claude 3 Opus took the tasks that demanded heavy reasoning and complex decision-making. Claude 3 Haiku took high-volume tasks that had to be very fast while still requiring good reasoning.

*What does an agentic system look like as a product?*
Factory's Code Droid is one example. Given a ticket from a project management system such as Jira or Linear, it works on the task and then opens a pull request implementing the feature or fix that the ticket requested.